**Timeline of an eval round in the skill-creator skill**

The skill-creator skill, part of Anthropic's claude-plugins-official GitHub repository, has Claude test a skill by launching subagents that run each test prompt with the skill and against a baseline. Claude's work changes as those runs progress.

**While the runs are still going.** Claude is told not to sit and wait. It drafts quantitative assertions, meaning checks to be evaluated against a run's outputs, for every test case and explains them to the user. When `evals/evals.json` already holds assertions, Claude reviews those and describes what they check. Drafted assertions are written to two places: the `eval_metadata.json` file of each test case and `evals/evals.json`. Claude also tells the user what the results viewer will show, which is both the qualitative outputs and the quantitative benchmark.

**As each run finishes.** A completed subagent task sends a notification carrying `total_tokens` and `duration_ms`. Claude saves these at once to `timing.json` in the run directory:

```json
{
  "total_tokens": 84852,
  "duration_ms": 23332,
  "total_duration_seconds": 23.3
}
```

The numbers are not persisted anywhere else, so the notification is the only opportunity to capture them. The skill says to handle each notification on arrival and not to batch them.

**Once every run is done.** Step 4 of the workflow begins, with five parts in a fixed order:

1. Grade each run.
2. Aggregate the results into a benchmark.
3. Do an analyst pass.
4. Launch the viewer.
5. Tell the user where to review the results.